To learn who spoke and what they said during live transcription, a Zoom Video SDK for Linux app reads `getSpeakerName()` and `getMessageContent()` from an `ILiveTranscriptionMessageInfo` object. To learn whether transcription has started or stopped, it watches for `ZoomVideoSDKLiveTranscription_Status_Start` or `_Stop`. As the video-sdk/linux skill of the partner-built Zoom plugin shows, the text arrives in `onLiveTranscriptionMsgInfoReceived` and the status in `onLiveTranscriptionStatus`.

```cpp
// Receive transcription in callback:
virtual void onLiveTranscriptionMsgInfoReceived(ILiveTranscriptionMessageInfo* info) override {
    const char* speaker = info->getSpeakerName();
    const char* content = info->getMessageContent();
    printf("[%s]: %s\n", speaker, content);
}

// Monitor transcription status changes:
virtual void onLiveTranscriptionStatus(ZoomVideoSDKLiveTranscriptionStatus status) override {
    // ZoomVideoSDKLiveTranscription_Status_Start or _Stop
}
```